In Claude Managed Agents (beta), the session sandbox is the place where code execution, file operations, and bash are handled. It takes over a job that belongs to the developer in a Messages API agent loop, namely provisioning a sandbox in which agent-generated code can run. After migrating, that self-provisioned sandbox is among the pieces you stop managing.